Every month Kwame emails forty engineers asking them to guess how much they used Claude Code, so that he can split one Microsoft Foundry bill across departments. The guesses never add up.

He needs per-user cost attribution. Anthropic's analytics dashboards can't supply it, because Claude Code does not send metrics from the customer's cloud back to Anthropic. On Amazon Bedrock, Google Cloud's Agent Platform, and Microsoft Foundry there are three options:

- **OpenTelemetry**: export metrics from each developer's machine to his own observability stack for per-user token counts, costs, and tool activity.
- **A Claude apps gateway**: self-hosted, with per-user usage attribution, OTLP metrics with token counts, and per-user spend limits.
- **An LLM gateway**: a proxy that carries all Claude Code traffic and tracks spend per key. One reported tool, LiteLLM, is unaffiliated with Anthropic and has not been audited for security.